**Creating a self-hosted session while no worker is running**

No failure occurs when you create a Claude Managed Agents (beta) session for a self-hosted sandbox at a moment when none of your workers is connected. Anthropic places the session in line as a work item, and it stays in line until a worker picks it up. This behavior comes from the `self_hosted` environment type, which acts as a work queue served by your environment workers.